**Cleaning up our Gemfile: `aws-sdk-bedrock` and `aws-sdk-bedrockruntime` look like duplicates. Can one go?** *Ruby app calling Claude on Amazon Bedrock.*

They're separate gems with separate roles. The base setup for the `bedrock-runtime` endpoint is this pair, so keep it:

```ruby
gem "anthropic", "~> 1.0"
gem "aws-sdk-bedrockruntime"
```

The other gem, `aws-sdk-bedrock`, is AWS's Bedrock client, and the setup adds it only for Anthropic's example that lists available models. If nothing in your app uses it, it's the candidate for removal.

Leave the `~> 1.0` constraint alone during the cleanup. It holds the SDK at the last major version before API version `2026-10-21`, which Claude models numbered 4.6 or lower don't support on Bedrock.